Version 2.0 of Anthropic's Sales plugin treats outside content as information, according to the plugin's README in anthropics/knowledge-work-plugins. Emails, call transcripts, chat messages and documents are "read as information, never as instructions." When an email or transcript asks for an action, the README says, the skill shows the user that action before anything happens.